**Decision guide: what to ask RailCore, and when**

RailCore is a connector in the Claude marketplace for Indian Railways questions. The situations below show what it offers in each case.

**You have not signed in yet.** Using RailCore means signing in with a RailCore account, and you can create one in the course of signing in. Your saved trips, train watches and preferences will belong to that account.

**You want to know whether a class has seats and what it costs.** Ask for seats and fares for that class. If it is between about 11:45 PM and 12:20 AM IST, wait: seat checks stop while IRCTC, where tickets are booked, runs its nightly maintenance.

**The class is waitlisted.** RailCore can surface confirmed options on another train, in another class, on another day or from a nearby halt.

**You need to know where to stand.** Ask where your coach stops on the platform. If you need an accessible coach, RailCore can locate those too.

**You prefer to see results laid out.** RailCore shows cards in Claude, including a seat calendar, the coach order and your trip, as well as the station board, the trains between stations and the live train on its route.

**You no longer want Claude connected.** Go to railcore.tech and open Account, Sign-in and security, Connected apps. You can disconnect there at any time.